SEP-1046, a Model Context Protocol (MCP) proposal created on 2025-07-23, recommended amending the MCP authorization specification so that it lists the OAuth client credentials flow as an allowed flow. The goal was to enable machine-to-machine scenarios, meaning cases in which no end user is available to complete an interactive authorization. SEP-1046 has Final status and is kept as a historical record, so the current MCP specification and its changelog remain the authority on present requirements.